**Q: Can my MCP server pre-fill an elicitation form so people aren't starting from blank fields?**

It can suggest starting values. In the 2026-07-28 Model Context Protocol (MCP) specification, every property type in a form mode `requestedSchema` (string, number, boolean and enum) supports an optional `default`:

```json
{
  "type": "boolean",
  "title": "Display Name",
  "description": "Description text",
  "default": false
}
```

Clients that support defaults SHOULD pre-populate form fields with these values. That recommendation applies only to clients with default support, so a pre-filled field is not guaranteed everywhere. The default is a starting point, since clients must let users review and modify form responses before sending them.